**Q: I've been describing Access Transparency to my team as a permission setting for Anthropic staff. Is that fair?**

No, it is a record and not a control. With Access Transparency enabled, each view of your covered content by an Anthropic employee writes an `anthropic_access` activity to your Compliance API Activity Feed. The feature neither grants access nor restricts it. The purposes for which Anthropic personnel may access your content are set by two things: your agreement with Anthropic and Anthropic's Usage Policies (https://www.anthropic.com/legal/aup). Those purposes are the same for your organization with Access Transparency enabled as they are without it. What enabling changes is your visibility: human views of covered content get recorded, each under a published reason code such as `safety_review` or `incident_response`.